**`WorkspaceCreatedIncompleteErrorDetails`**

`WorkspaceCreatedIncompleteErrorDetails` is an error details object in the Claude platform's Workspaces API with two fields. One is the error code `workspace_created_incomplete`, and the other is a `workspace_id` string giving the ID of the Workspace that the request created. It accompanies an HTTP 503 error meaning that the Workspace was created but some of what the request asked for did not take effect, or may not have. The create should not be sent again.

```
error_code: "workspace_created_incomplete"
workspace_id: string
```